The `build-agent` skill in Anthropic's Small Business plugin produces a real skill that has the same shape as every other skill in the plugin. Its output is a `SKILL.md` file containing frontmatter and numbered steps. A `reference/` folder is added as well, but only if the amount of detail in the owner's task warrants one.